**Starting over in an Agent SDK session without losing the old conversation**

You may want later prompts to carry none of the earlier history while still being able to revisit that history another time. The Claude Agent SDK allows both. The context can be emptied mid-session, and the conversation you left stays stored on disk, recoverable by supplying its session ID through the `resume` option. The prompt that performs this reset is `/clear`.